An operations lead at a fund administration firm is deciding whether to recommend a marketplace add-on to his team. Before he does, he wants to know exactly what comes in the package.

The Statement Auditor plugin in the Claude marketplace lists four included items:

- `audit-xls` checks a spreadsheet for formula accuracy, errors and common mistakes.
- `nav-tieout` ties a limited partner (LP) statement to the fund's NAV (net asset value) pack.
- `xlsx-author` writes a .xlsx file to disk without a live Excel workbook.
- `statement-auditor` audits a batch of pre-generated LP capital-account statements against the NAV pack before distribution.

He can tell his team that the four together cover spreadsheet checks, a single-statement tie-out, file creation and a batch audit. The plugin as a whole is described as auditing pre-generated LP statements before distribution.